**Approving and blocking domains for sandboxed processes (TypeScript Agent SDK)**

Sandboxed processes in the TypeScript Agent SDK can be given a list of domains reachable with no approval and a list of domains that are off limits. When the two conflict, the block wins. Both lists begin empty. The allow side has a known limit: the built-in proxy checks only the hostname requested and, by default, neither terminates nor inspects TLS, which means domain fronting or a similar technique may get around it. In the `SandboxNetworkConfig` under `sandbox.network`, the blocking list is `deniedDomains` and the approving list is `allowedDomains`.